Five minutes without data ends a Claude API stream in the Anthropic Go SDK by default, once that stream has started. The limit concerns the gap with no data and is not a cap on the stream's total length. Programs that need a different allowance, or none at all, can change it on a single request or on the client. The request option for this is `option.WithStreamIdleTimeout()`, and passing `0` removes the limit:

```go
option.WithStreamIdleTimeout(0)
```